`token_count`, `files`, and `skills` are valid values for the `group_type` filter on the list endpoints of Claude Platform's Rate Limits API, but each one yields an empty `data` list. Neither the organization endpoint nor the workspace endpoint returns limits for the Token Counting API, the Files API, or the Skills API. This Python SDK loop therefore prints nothing:

```python
client = anthropic.Anthropic()

for entry in client.organization.rate_limits.list(group_type="files"):
    print(entry.group.type)
```